**A pinned `ssh` path from device management that has no effect**

An `ssh` path delivered to Claude Desktop through device management can be canceled by another place where settings are managed. This happens when a bootstrap server or the Enterprise Admin Console omits the key. The remedy is to include it in all of those places, with the bootstrap server sending macOS, Linux, and Windows devices only the path for their own platform. The key in question is `sshClientPath`, supported in Claude Desktop 1.46388.1 or later.